**Q: I assumed each Claude project was sealed off from the rest. Is cross-project messaging something I'd have to opt into?**

It's the reverse: messaging is on by default. The setting is **Let this project and other projects message each other**, in the General section of **Project settings**. It works in both directions, controlling whether the project can message your other projects and whether it can receive messages from them. Turn it off in a project that shouldn't exchange messages.

A separate setting, **Let Claude access this project from elsewhere**, governs whether Claude in your other projects can read the project and manage its threads. That one is off by default, unless you allowed access in Claude Duet. Projects are in public beta on Pro, Max, Ultra, Team, and Enterprise plans.